A 20,000-token input fits within the context of nearly every Voyage AI text embedding, multimodal, or reranker model, because those models allow 32,000 tokens. One of them is too small for it. The legal retrieval model has half that room, 16,000 tokens, which matters when embedding long contracts for a Claude-based research tool. That smaller-context model from Voyage AI by MongoDB is `voyage-law-2`.